`POST /v1/proposals` submits a policy proposal to NVIDIA OpenShell's sandbox-local API at `http://policy.local` (v0.1.2). The body takes an `intent_summary` and one or more `addRule` operations, each carrying a complete narrow `NetworkPolicyRule`. The Policy Advisor guide gives this REST-inspected example:

```json
{
  "intent_summary": "Allow gh to update repository contents in NVIDIA/OpenShell only.",
  "operations": [
    {
      "addRule": {
        "ruleName": "github_api_repo_contents_write",
        "rule": {
          "name": "github_api_repo_contents_write",
          "endpoints": [
            {
              "host": "api.github.com",
              "port": 443,
              "protocol": "rest",
              "enforcement": "enforce",
              "rules": [
                {
                  "allow": {
                    "method": "PUT",
                    "path": "/repos/NVIDIA/OpenShell/contents/**"
                  }
                }
              ]
            }
          ],
          "binaries": [
            {
              "path": "/usr/bin/gh"
            }
          ]
        }
      }
    }
  ]
}
```